Fatima installed the sandbox runtime to isolate her Claude Code sessions and was about to start it straight away, expecting sensible access to her repository and the internet.

Out of the box, `@anthropic-ai/sandbox-runtime` (a beta research preview) is far tighter than that. It blocks network access and allows writes only to a small set of built-in runtime paths. She has to describe what the session may reach before she launches Claude Code through it.

There are two places for that configuration. She can create `~/.srt-settings.json` in her home directory, or she can keep the settings in another file and point the runtime to it with `--settings`. The configuration schema is documented in the package's README at https://github.com/anthropics/sandbox-runtime. With the file written, she launches from her project directory with `srt claude`.